A lab technician asks Claude to tidy a folder of instrument exports in the Claude tab of Claude Desktop. One shell command never runs, and no prompt appears for him to approve or reject. He expected a question, because the session is in **Manual** mode.

His organization connects through Claude Platform on AWS, and one explanation is the provider's review of shell commands. In Claude Desktop 19.39161.1 or later, Manual-mode sessions in the Claude tab ask the inference provider to review the shell commands Claude wants to run and the sub-agents it starts. When the review flags a command, that command isn't executed, and Claude doesn't ask the user about it. The missing prompt is expected in that case. The review applies even where `autoModeEnabled` is `false`, and Claude Desktop has no setting that turns it off.